PropertyMe is a plugin listed in the Claude marketplace, where it carries the "Anthropic verified" label. Its purpose, as its listing describes it, is to connect PropertyMe to Claude. The listing states the benefit of that connection in these words: "access deeper insights and get more from your portfolios."